`anthropic-maintenance` is the policy of the maintenance IAM role in the Enterprise Frontier Safeguards (EFS) Terraform setup file for Amazon S3. Under `slab/`, `media/`, `slab-manifest/` and their `safeguards-data/` copies it reads, writes and soft-deletes: it holds `s3:DeleteObject` and never `s3:DeleteObjectVersion`. It also reads inventory reports and the bucket configuration, and uses `kms:GenerateDataKey` and `kms:Decrypt` on the bucket's key through S3. The grant `s3:ListBucketMultipartUploads` covers a call that Anthropic did not make when the file was written; it is included so that a later use needs no update.